A chat user who sends a message to Claude and then sees nothing for 10-30 seconds is waiting on the full response to be generated. Chat users generally expect words to appear right away. On Amazon Bedrock, the fix is to have the generated text delivered chunk by chunk as soon as each piece is available. The Python function that does this is `converse_stream`, called on the Bedrock client with the conversation in `messages` and the Claude model ID in `modelId`:

```python
response = client.converse_stream(messages=messages, modelId=model_id)
```